One project ID next to two or more different tag values is an expected sight in reports from Claude Platform's Usage and Cost Analytics API, which is in beta under the header `analytics-usage-cost-2026-08-24`. For example, a project that had usage under one value and then more usage under a second value shows a row for each. A separate row exists for any value with usage or cost behind it. The cause is an edit to the project tag during the requested range: someone set, changed, or removed the value.